Enterprise-managed authorization for Claude launched on June 18, 2026 with Okta as its supported identity provider, and Anthropic described support for additional identity providers as coming soon. Seven Model Context Protocol (MCP) providers supported it at launch: Asana, Atlassian, Canva, Figma, Granola, Linear, and Supabase. Slack was listed at that time as coming soon.